**I put Opus in the top-level `model` because it's the advisor. Did I get that backwards?**

*The goal is Claude Sonnet doing the work with Claude Opus advising, through the Python SDK.*

Yes, swap them. In a Messages API request that uses the advisor tool (beta), the top-level `model` is the executor, the model that performs the task. The advisor, which supplies strategic guidance, is named by the `model` inside the tool definition. This request has `claude-sonnet-5` executing and `claude-opus-5-6` advising:

```python
client = anthropic.Anthropic()

response = client.beta.messages.create(
    model="claude-sonnet-5",
    max_tokens=16000,
    betas=["advisor-tool-2026-03-01"],
    tools=[
        {
            "type": "advisor_20260301",
            "name": "advisor",
            "model": "claude-opus-5-6",
        }
    ],
    messages=[
        {
            "role": "user",
            "content": "Write a rate limiter in Go. Keep it brief.",
        }
    ],
)
```

If you change either model, the two must still form a valid pair.